Years ago, Tomás contributed to a small library whose founder vanished, and for months nobody knew who could make decisions. Now he builds servers for the Model Context Protocol (MCP) and wonders whether the same gap exists there.

It did, and SEP-2085 (created 2025-12-05, status Final) was written to close it. The MCP governance document named Justin Spahr-Summers and David Soria Parra as Lead Maintainers, also called BDFLs, yet it did not say what would happen if one or both of them left. The SEP observed that an unexpected departure, with no defined process, could create uncertainty about who leads the project and who holds decision-making authority.

SEP-2085 responded with a Succession section for the MCP Governance document, covering both the case where some Lead Maintainers remain and the case where none do. The SEP is a historical record of the accepted design.